Six clause types make up the contract positions a legal team records in this playbook template, each under its own heading:

```markdown
## Contract Review Positions
### Limitation of Liability
### Indemnification
### IP Ownership
### Data Protection
### Term and Termination
### Governing Law
```

After them come NDA Defaults, for non-disclosure agreements, and Response Templates, which takes either paths to template files or inline templates for common inquiries. The template is the example `legal.local.md` file shown in the README of the Legal Productivity Plugin from Anthropic.